Each farm cooperative using a crop-advisory chatbot pays for its own members' questions. One worker process has been running for a long time with credentials that it loaded at startup, and it now gets 401 `authentication_error` for a cooperative that other workers serve without trouble.

The chatbot uses linked billing, a Claude API feature in beta on Claude Platform, and it authenticates with each customer's access token, obtained through OAuth. On such a request, a 401 `authentication_error` says that the token has stopped working. Three things cause this: the token expired, a refresh replaced it, or it was revoked.

Here the likely story is that another worker refreshed and the old process kept the replaced token. The developer should send the request again with the cooperative's newest access token, or refresh the OAuth tokens to get a working one.